A style guide that an application wants available to Claude indefinitely should be uploaded with no end time. It then persists in Files API storage until someone deletes it.

```python
guide = client.files.upload(
    file=("style-guide.pdf", open("style-guide.pdf", "rb"), "application/pdf"),
)
print(f"Expires at: {guide.expires_at}")
```

The output shows `None`, which is what `expires_at` holds for a file with no expiry when the request goes through `client.files` with no beta header (Anthropic Python SDK 0.124.0 or later). The result comes from omitting the upload parameter `expires_in_seconds`.